**How a secret in a user-added MCP server reaches an SSH host from Claude Desktop**

A secret travels from the user's device to the remote host when it is passed as an argument to a local MCP server, or stored in an environment variable whose name begins with `MCP_`. Other variables are not sent, apart from a few fixed logging and runtime names, including `NODE_ENV` and `DEBUG`. The server's command goes along too. This is how Claude Desktop handles, in an SSH remote session, the local servers that users add under **Settings > Developer**.